**Code review: a Python formatter that treats every setting as a switch**

The function under review formats entries from the `updates` array of a `claude_organization_settings_updated` activity, which the Compliance API returns from `GET /v1/compliance/activities`.

```python
def describe(update):
    state = "on" if update["current_value"] else "off"
    return f'{update["type"]} turned {state}'
```

**Comment 1: the lookup can fail.** `current_value` is optional and nullable, so use `update.get("current_value")` and handle `None` separately from `False`.

**Comment 2: support contact updates have three shapes.** The on/off wording suits `support_contact_always_include_admins_owners`, whose values are booleans. It is wrong for `support_contact_mode`, the organization's support contact routing mode, where each value is `"ai_support_only"`, `"human_support_restricted"`, `"unspecified"` or null. All three strings would print as "on". It is also wrong for `support_contact_designated_groups`, whose values are arrays of strings.

**Comment 3: retention changes are structured.** For `data_retention_periods`, both value fields are arrays of objects or null. Each object in `current_value` has a `data_type`, a numeric `duration` and a `timescale`, and the formatter discards all three.

**Comment 4: seat quotas are maps.** `subscription_item_quotas` maps each seat type to a quantity, and a null quantity means unlimited or unmetered.

Suggested revision:

```python
def describe(update):
    kind = update.get("type")
    value = update.get("current_value")
    if value is None:
        return f"{kind}: no value reported"
    if kind == "data_retention_periods":
        return "; ".join(
            f'{p["data_type"]}: {p["duration"]} ({p["timescale"]})' for p in value
        )
    if kind == "subscription_item_quotas":
        return "; ".join(
            f'{seat}: {"unlimited/unmetered" if qty is None else qty}'
            for seat, qty in value.items()
        )
    if isinstance(value, bool):
        return f'{kind} turned {"on" if value else "off"}'
    return f"{kind}: {value}"
```